Reading a result can lead to more work. In Claude Managed Agents (beta), an agent that uses dynamic workflows, the feature that lets it write multi-agent programs and start runs of them, can begin a new run when it reads what a previous run returned. For instance, a run over a folder of contracts ends, and a second run follows it. Your completion logic has to repeat its open-run check for this reason, picking up any later run from its own `workflow_run.created` event.